**Claude Code's transcript retention period**

The retention period sets how long Claude Code keeps session transcripts, the saved records it needs to resume a session. It is 30 days by default, and Claude Code removes transcripts after it passes, following its retention sweep rules. Once a transcript is gone, `claude --resume <session-id>` has nothing to match, so a deleted transcript is one of the common causes of the error `No conversation found with session ID: <session-id>`.